**Hostnames are case-insensitive, so `API.Example.com` in my sandbox code should be harmless. Why might those requests be refused after we upgrade self-hosted Claude Managed Agents to 0.20.0?**

Case matters if that code sends its traffic through the egress gateway. On 0.20.0, sandbox code that uses the egress gateway should write hostnames in lowercase, or its requests can be refused.

For your example, write `api.example.com` in place of `API.Example.com`. Search the code that runs in your sandboxes for hostnames with capital letters and lowercase them. When you upgrade from 0.18.0, make these edits before the maintenance window. The item concerns deployments where sandbox code uses the egress gateway.